**Q: What does a connector request record actually contain? I want to know if I can show who decided it and when.**

You can. Each item in the `data` array from `GET /v1/organizations/connector_requests` (Connectors API, beta, Claude Enterprise only) has `type` set to `connector_request` and includes `resolved_at` and `resolved_by`. The full shape, with placeholder values:

```json
{
  "blocked": true,
  "connector_id": "connector_id",
  "created_at": "2019-12-27T18:11:19.117Z",
  "directory_connector": {
    "id": "id",
    "description": "description",
    "directory_url": "directory_url",
    "name": "name",
    "type": "directory_connector",
    "url": "url"
  },
  "latest_requested_at": "2019-12-27T18:11:19.117Z",
  "resolution_id": "resolution_id",
  "resolved_at": "2019-12-27T18:11:19.117Z",
  "resolved_by": {
    "email_address": "email_address",
    "name": "name",
    "type": "user_actor",
    "user_id": "user_id"
  },
  "status": "approved",
  "type": "connector_request"
}
```

The record has no top-level `id`; `directory_connector.id` identifies it.